A backend developer at a logistics company needs to register a new destination for his organization's notifications. First he wants to see which destinations already exist, so that he doesn't add a duplicate.

Both steps use one path in the Claude API's beta organization Webhooks API, and the HTTP method decides which action runs. Such a destination is called an organization webhook endpoint. To see the organization's existing endpoints, he sends a GET request:

```
GET /v1/organizations/webhooks
```

If the one he needs is missing, he creates it with a POST request to the identical path:

```
POST /v1/organizations/webhooks
```

GET on `/v1/organizations/webhooks` lists the organization's webhook endpoints, and POST on it creates an organization webhook endpoint. Neither request has an endpoint ID in its path.